Marisol keeps the books for a mid-sized furniture importer, and her owner wants to see how this quarter's results moved against the last one before a meeting with the bank. She wonders whether Claude can draft the statements and whether she can hand them straight over.

The financial-statements skill in the finance plugin, part of Anthropic's knowledge-work-plugins GitHub repository, generates financial statements (income statement, balance sheet, cash flow) with period-over-period comparison and variance analysis, meaning it sets one period beside another and examines the differences. That covers the drafting.

It does not cover the sign-off. The skill states that it assists with financial statement workflows but does not provide financial advice, and that all statements should be reviewed by qualified financial professionals before use in reporting or filings. Marisol therefore routes the draft to a qualified reviewer before it goes into anything she reports.